**Q: Our repaired Claude Haiku 5.5 agent drops no thinking blocks at all now. Can I close the migration ticket?**

Not on that alone. In the three-arm protocol for preserved thinking on the Claude API, Arm 3 (the fixed harness, run with `drop_block` set) has two targets:

1. The test slice produces no `prefix_binding_mismatch` entries, the records of `thinking` blocks invalidated by edits to earlier conversation content.
2. The eval score is within noise of Arm 1, the existing score for the original harness.

You have described the first; compare scores for the second. Also confirm that the slice replays thinking on most turns and was captured on the target model, because a zero from any other slice is a broken measurement.